# Design note: a table for recording workflow run outcomes

An operations dashboard needs one row for each dynamic workflow run in our Claude Managed Agents sessions (beta). A run is started by the agent, moves through named phases and creates its own threads. This note records how platform behavior shaped the columns.

**Text widths.** The server cuts run and phase names to 64 characters and descriptions to 256 characters, so the columns use those widths. Truncation can make two long names equal, so rows are keyed on the run's id and never on its name.

**Refused starts.** A workflow that the server refuses at the start produces a `workflow_run.error` event and no run. These cases go to a separate event log, since there is no run for a row to describe.

**Error column.** It stores `result.error.type` verbatim. Three values get their own dashboard labels:

| Value | Label |
|---|---|
| `thread_limit_error` | Went over the server's limit on threads across the run's life |
| `unknown_error` | Went over one of the server's other workflow limits after starting |
| `program_error` | Broke a workflow rule that is not a limit |

Both `unknown_error` and `program_error` are preceded by a `workflow_run.error`, so the writer must not treat that event as the final record. It waits for `workflow_run.status_ended`.

**Thread count.** The stated limit is 1,000 threads over a run's life, and an early draft added a database check rejecting larger values. We removed it, because the number of a run's threads might still pass 1,000. The dashboard now warns as a run approaches that figure and relies on `thread_limit_error` to mark an actual breach.